A freelance consultant is helping a candle maker set up an AI sales agent and wants to know, by name, which tools do the setup and which send campaigns.

The MyChatBot connector for Claude includes these setup and knowledge tools:

- `build_assistant`
- `create_faq_knowledge_base`
- `create_product_feed_integration`
- `create_products_integration`
- `create_website_widget`

For outreach, meaning messages sent out to customers, it has three tools:

- `immediate_outreach_create`
- `immediate_outreach_preview_audience`
- `immediate_outreach_update_status`

The candle maker does not need to memorize them, since the connector is run in plain English from a Claude chat. MyChatBot's listing also says Claude previews a campaign's audience and waits for approval before anything sends.